**Browser use tool availability by API**

The browser use tool (`browser_toolset_20260801`), which lets Claude navigate, read, and interact with webpages in a browser that the developer's application runs, is offered through the Messages API. It works on select models only, such as Claude Opus 5.5 and Claude Sonnet 5, and the list of models varies by platform. The tool is not currently available in Claude Managed Agents.